After a review round, a freelance designer opens her client's pitch deck in Canva and finds long strings of notes from several reviewers. Working through them and making each change by hand would take her afternoon.

The Canva plugin for Claude can take on this step. A user can ask it to read the comment threads on a Canva design and apply the suggested changes automatically; implementing comment feedback is one of the plugin's six specialized skills. The designer simply describes the request in plain language. According to the plugin's listing, all edits go through a preview-and-approve flow before being committed, so she stays in control of what changes in the deck. The plugin requires connecting to the Canva MCP server.